A second-year graduate student has a promising project on paper, but cannot tell which parts of it she is committed to and which she could change if experiments go sideways. Phase 5 of the Skill 9 Meta-Framework, the complete workflow in the scientific-problem-selection skill of Anthropic's Bio-Research plugin (knowledge-work-plugins repository), is built for that question. It is called Parameter Strategy, corresponds to Skill 4 and takes about 2-3 days.

She works through six steps: inventory all project parameters, identify which are fixed and which are floating, assess whether the project is over- or under-constrained, select a strategic fixed parameter, plan flexibility for contingencies, and write a 2-page Parameter Strategy Document. The inventory comes first, and the judgment about too many or too few constraints follows once each parameter is marked fixed or floating.